A newly appointed chief operating officer has been told to set up a central AI team and has no idea what mandate to hand it. One reference point is Cox Communications, the third-largest US cable provider, which created its Center of Excellence for AI in 2024. Eric Pace, Head of AI, leads it. In Anthropic's June 25, 2026 Q&A, president Mark Greatrex said he asked the center for three things. The first was AI to accelerate profitable revenue growth, which he called the company's number one priority. The second was AI to step-change customer experience. The third was AI to take real cost out of operations. The officer can note that Greatrex singled out growth, and not cost reduction, as Cox's top priority.